Omar already has a script that rejects destructive commands when Claude calls a tool. Now he wants the same check on commands that skills run while loading, and he has started copying the script because he assumes the second event needs a different reply.

No copy is needed. Claude Code's `PreSkillShellCommand` event (v2.1.332 or later), which fires before those injected commands, takes its JSON response in the `PreToolUse` format. A script shared by both events leaves the event name in its output unchanged:

```json
"hookEventName": "PreToolUse"
```

A script that runs only on the skill-loading event can set `hookEventName` to `PreSkillShellCommand` instead.

Omar registers the one script under both events. He should check one difference: on `PreSkillShellCommand`, a response with `permissionDecision: "ask"` or `"defer"`, or with any `updatedInput`, blocks the command.